**I use Claude Code with a screen reader in Apple Terminal and rely on the bell sound. Will `/terminal-setup` silence it? It may already be off from when I first installed.**

In Claude Code's screen reader mode, `/terminal-setup` leaves Apple Terminal's bell setting unchanged, so a terminal bell that is on stays audible. Outside that mode, the command turns off the profile's audible bell, which could explain what you noticed.

Because the setting is left as it is, a bell that an earlier run switched off stays off until you restore it. In Apple Terminal, go to Settings → Profiles → Advanced and turn "Audible bell" back on.